Two kinds of users reach Anthropic's Verification Portal, the site for linking cloud accounts, by a route other than a plain sign-in. A company without any Anthropic organization registers there for free and chooses **Company or organization**. Someone whose Claude Console sign-in goes through Google Cloud or AWS visits the Console's Grants or Programs page and clicks **Open Verification Portal**.